Two colleagues maintaining a contract-summary tool disagree. One says moving to a newer Claude model will save money, and the other says it only buys better answers. Neither wants a long experiment.

The answer depends on the workload's regime: whether it is ordinary or frontier-hard decides whether upgrading is a cost lever or a quality lever. The model × effort cost walk, an eval-driven search on the Claude API, reveals the regime in one bounded probe. That probe is the entry cell, the highest cost-plausible new-generation tier at low effort, scored against a quality floor registered beforehand.

In two measured migrations, the entry cell passed at low effort on the ordinary-workload eval and failed the floor on the frontier-hard eval. The colleagues can set their floor, run that one cell on the tool's own eval, and see which case they resemble.